# Test plan for a local `bash_20250124` handler

This plan checks that a copy of the bash handler from Anthropic's Python orchestration mode example, a Claude API agent that delegates to parallel subagents, still behaves like the original after edits. The entry point returns `(output, is_error)`, and `run_bash` executes the command without any sandbox:

```python
def handle_bash_block(block) -> tuple[str, bool]:
    if block.input.get("restart") is True:
        return "Shell restarted.", False
    command = block.input.get("command")
    if not isinstance(command, str) or not command:
        return "bash error: no command was provided.", True
    return run_bash(command)
```

**Setup.** With the `DOC_TEST_MODE` environment variable set, `WORK_DIR` comes from `tempfile.mkdtemp(prefix="orchestration-")`, contains a small `sample.py`, and is removed at exit by an `atexit` hook calling `shutil.rmtree`. Without it, `WORK_DIR` is `os.getcwd()`, so commands touch the launch directory. The variable exists for the automated docs harness; leave it unset for real runs.

| Input | Expected output | `is_error` |
|---|---|---|
| `{"command": "true"}` | `(no output)` | False |
| `{"command": "exit 3"}` | begins with `(exit code 3)` | True |
| `{"command": "sleep 120"}` | `command timed out after 60s` | True |
| `{"command": ""}`, `{"command": 7}` or `{}` | `bash error: no command was provided.` | True |
| `{"command": "seq 1 100000"}` | 8000 characters, then `(truncated at 8000 chars)` | False |
| `{"restart": True}` | `Shell restarted.` | False |

**Further assertions.** None of these cases raises an exception. Text sent to stderr follows stdout in the same string. Every executed command is first printed to the script's stderr as `[bash] <command>`.

**Known gap.** `export X=1` followed by `echo $X` returns `(no output)`, because each call gets a fresh subshell and `restart` resets nothing. The tool contract describes a persistent session, so a production handler should use a long-lived shell, and this test should then expect `1`.